**Setting Claude Code configuration for a whole organization**

An admin who needs every Claude Code user to receive the same configurations and the same permitted Model Context Protocol (MCP) tools can distribute them centrally, at a level that overrides user and project settings. Anthropic's guide to scaling agentic coding describes Claude Code as powerful but potentially inconsistent as an individual tool, and says central control makes it a governed, enterprise-ready development platform. The mechanism is called enterprise managed policy settings.